When you want Claude Code to tell you which large jobs could make or save the most money, and you already have a target such as lowering cloud spending, write that target as a prompt after the `/big-bets` command, as in `/big-bets cut our cloud bill`. The prompt is optional. You can type the command in two places: the Claude Code prompt or a new cloud session. Your account needs access to auto mode for it to work. This is a public beta feature on some plans, and organizations with the HIPAA configuration can't use it.